Grouping an organization's security controls from the Compliance API's Security posture results on Claude Platform should allow for groups that the code has never seen, since more can be added. An unfamiliar value deserves its own group. The 10 known ones are `healthy_adoption`, `claude_code_managed_settings`, `claude_code_admin_console`, `cowork_desktop_mdm`, `cowork_admin_console`, `chats_desktop_mdm`, `connectors_integrations`, `capabilities`, `data_privacy` and `identity_access`. Each control reports its group in the `section` field.